The organization webhook endpoint limit on the Claude API is 32 per organization. These endpoints, part of a beta feature managed through the Admin API under `/v1/organizations/webhooks`, are the URLs to which Anthropic sends events about the organization. Any request that would push the organization's total above 32 is refused with a `400` status.